**Five iOS contact-center failures and where they are diagnosed**

Five failures in a Zoom contact-center integration on iOS have a documented cause and fix: error callback signature drift, channel sessions that are duplicated or stale, a rejoin URL that arrives but does not lead to a successful rejoin, background/foreground changes that break the session, and a view that never appears although the service started. All five are collected on one page, titled iOS Common Issues. That page belongs to the contact-center skill of the partner-built Zoom plugin for Claude, which is kept in the anthropics/knowledge-work-plugins repository on GitHub.